`anthropic-user-profile-id` follows a per-message rule on Claude Platform when an Enterprise Admin API key that can read user-profile messages calls the Safety Cases API (beta). Only some of these keys, in some organizations, have that ability.

| Message | Correct request | Returns a 404 error |
| --- | --- | --- |
| Sent with a user profile | Header set to that user profile's ID | Missing ID, or another user profile's ID |
| Any other message | No header | Sending an ID |